**The script succeeded, but the output is missing**

A data analyst asks Claude to clean a survey export. The command finishes and reports that it wrote the results under `/tmp`. She opens `/tmp` on her laptop and finds nothing.

In Chat and Cowork on Claude Desktop for Claude for Government, shell commands run inside the sandbox, a dedicated local virtual machine. The `/tmp` that the command used belongs to that virtual machine. On her device, commands can write only to the folders attached to the task and to the task's working folder. A file written anywhere else in the virtual machine does not appear in any folder on the device.

To fix it, she attaches the destination folder to her Cowork task and asks Claude to save the cleaned file there. Code sessions differ: they run on the workstation itself rather than in the virtual machine.